**Questions and answers: how Lovable runs Claude, according to Fabian Hedin's session**

*Who spoke, and under what title?*
Fabian Hedin presented "How Lovable vibecodes production software at scale" at Code with Claude. He was billed as Cofounder and CTO of Lovable, a platform that non-developers use to ship production software.

*What was the session about?*
Hedin walked through systems of Lovable's own making, built for the purpose of running Claude reliably at consumer scale.

*How much traffic was involved?*
The session description put it at 600M+ monthly sessions, that is, more than 600 million a month. That figure described the software built on Lovable as of the time of the session, and it is the description's claim.

*What catches coding mistakes?*
That job belonged to what the description called the fleet-learning layer.

*What happens around a model release?*
Lovable built an eval loop (an evaluation loop) that, in the description's words, "gates every model release". The gate was described as applying to every release, not to selected ones.

*Did the session cover anything beyond those two systems?*
It did. A third topic was how to keep Lovable itself improving, listed after the fleet-learning layer and the eval loop.

*Can the talk be watched?*
The session's page on claude.com has a "Watch recording" link.